**Questions teachers ask about the 4Ds**

*What are the 4Ds?*
They are Delegation, Description, Discernment and Diligence, the four competencies of the AI Fluency Framework, which also goes by the name 4D Framework. Claude Academy's AI Fluency for K-12 Educators course shows how each one applies to what pk–12 educators do every day, including lesson planning and communicating with parents.

*Do I have to learn these skills from scratch?*
No. The framework builds on abilities that teachers already use, and those abilities transfer directly. The difference is that the collaborator is new.

*What does Description mean, and where have I practiced it?*
Description is communicating effectively with AI systems. It closely resembles lesson planning. When you plan a lesson, you define the outputs, lay out the steps and set the success criteria. A request to AI for a reading activity can be built the same way, by saying what the finished activity should be, how to get there and what would make it good.

*What does Discernment mean, and where have I practiced it?*
Discernment is the critical evaluation of AI's work. Its nearest classroom relative is the assessment of student work and curriculum materials. The scrutiny you give an essay or a new textbook unit is very similar to the scrutiny an AI draft needs.

*How do those two competencies relate?*
Description and Discernment together make up the Description-Discernment loop. With the reading activity, Description covers the request you write, and Discernment covers your critical reading of the activity that the AI returns.